**Lab exercise: from a local PDF to a cited answer with Claude**

Goal: store a lease agreement with the Files API and question it through the Messages API, in Python.

**Setup.** Install the `anthropic` SDK, version 0.124.0 or newer. The Files API is no longer in beta, so `client.files` needs no beta header; samples that send `files-api-2025-04-14` are older code.

**Part A: upload.** `client.files.upload()` takes its `file` argument in any of three shapes. A `pathlib.Path` or other `PathLike` is read on your behalf and is async-safe with `AsyncAnthropic`. A tuple spells out `(filename, content, content_type)`, as in `("lease.pdf", open("lease.pdf", "rb"), "application/pdf")`. An open binary file object is accepted too. This lab uses the path.

```python
import anthropic
from pathlib import Path

client = anthropic.Anthropic()
lease = client.files.upload(file=Path("lease.pdf"))
print(f"File ID: {lease.id}")
print(f"Size: {lease.size_bytes} bytes")
```

Record the printed `id` and compare `size_bytes` with the local file.

**Part B: ask.** Put two blocks in the user message: a `text` block with the question and a `document` block whose `source` names the stored file.

```python
response = client.messages.create(
    model="claude-opus-5-6",
    max_tokens=16000,
    messages=[{
        "role": "user",
        "content": [
            {"type": "text", "text": "When can the rent be raised?"},
            {
                "type": "document",
                "source": {"type": "file", "file_id": lease.id},
                "title": "Office Lease",
                "citations": {"enabled": True}
            }
        ]
    }],
)
for block in response.content:
    if block.type == "text":
        print(block.text)
```

**Part C: vary.** Remove `"title"` and `"citations"` and run Part B again. The request remains valid, since both fields are optional. `"citations": {"enabled": True}` is the field that enables citations.